**The 10x Genomics integration for Claude**

The 10x Genomics integration brings single cell and spatial analysis into a conversation with Claude. A researcher creates and manages single cell genomics analysis workflows by describing the work in ordinary language. Biologists can use it to analyze sequencing data that they generated themselves, and core labs can use it for batch processing.

Four kinds of action are available through natural language prompts: uploading data, configuring and launching Cell Ranger pipelines, monitoring the status of an analysis, and downloading results. The prompts take the place of command-line tools or web interfaces for these steps.

The integration works as a translator between the conversation and the 10x Cloud Analysis platform. It turns each conversational request into actions on that platform, and it streamlines workflows for three kinds of analysis: gene expression, cell multiplexing, and CRISPR screening.

Access has two parts. The first is an account: any user with a 10x Cloud Analysis account can access the integration, and the account can be created for free. The second is the application. The integration is packaged as a desktop extension in the Claude Desktop App, and it depends on Claude's ability to use local connectors through a desktop extension. A researcher who wants to use it downloads the Claude Desktop App and installs the extension from inside that app.